**Three places data lives in a 10-K, and how `edgartools` reaches each**

The `edgartools-sec-data` skill, part of the Research Desk workshop in anthropics/cwc-workshops, handles narrative sections, primary statements and segment data differently. All three start from a filing object, here called `filing`, and the first two use `tenk = filing.obj()`, the rich object returned for a 10-K or 10-Q.

| | Narrative sections | Primary statements (XBRL) | Segment and geographic revenue |
|---|---|---|---|
| Location | Numbered items of the filing | The filing's financials | Financial-statement notes (ASC 280) |
| Access | `tenk["Item 1"]`, `tenk["Item 1A"]`, `tenk["Item 7"]` | `tenk.financials` or `company.get_financials()` | Search of `filing.text()` |
| Result | Section text | Pandas-friendly tabular objects | Text that follows the note's heading |

**Narrative sections.** Item 1 describes the business, Item 1A holds Risk Factors, and Item 7 is Management's Discussion & Analysis. These numbers apply to 10-Ks, since 10-Qs use Part/Item naming. The sections run long, and the skill says to extract what is needed rather than paste them whole into a reply.

**Primary statements.** The financials object offers `income_statement()`, `balance_sheet()` and `cashflow_statement()`, and `company.get_financials()` gives the latest annual figures. For a year-over-year comparison, the skill uses the prior period's column, which the same statement usually carries, instead of fetching another filing.

**Segment data.** Concentration and regional shifts show up in the segment note, which is not one of the primary statements. The skill locates it in the plain text of the whole filing by trying the markers "Segment Information", "revenue by geographic" and "Disaggregation of Revenue" in turn. At the first one found it prints `text[idx : idx + 3000]`, where `text` is the filing text and `idx` is the marker's position, because the note's tables follow the heading.